# The policy check in Claude Desktop SSH remote sessions

When Claude Desktop runs a Code session over SSH, Claude Code executes on the remote host, whose own managed settings can take precedence over the organization's policy. From version 3.6556.1, Claude Desktop tests for this by asking Claude Code on the host which permission rules apply.

The test relies on the deny and ask rules sent with the policy. Settings that generate them include `builtinToolPolicy` entries with any value besides `allow`, scoped `disabledBuiltinTools` entries such as `Bash(curl *)`, read-only folders, and `toolPolicy` entries of `blocked` or `ask` on a managed MCP server.

Either of two outcomes counts as a failure. In the first, Claude Code lists none of those sent rules as managed policy. In the second, Claude Code reports that it left the policy out, and the managed settings it applies instead lack a limit from that policy.

The result is weak evidence. It is the host's Claude Code describing itself, and a failure blocks nothing. A single sent rule listed as managed policy is enough to pass, even when that rule comes from the host's own managed settings or those settings replace other parts of the policy.

Silence is also ambiguous. A failure normally produces a message in the session and can produce a collector event, but neither appears when the host's Claude Code version doesn't report its permission rules. A policy with no deny or ask rule produces neither unless Claude Code itself reports leaving the policy out. Following a restart of Claude Desktop, a session shows the message again only once Claude Code has answered again.